**Quantium's "ALL IN on AI": is that just about putting AI features into what they sell?**

No, it covers more than products. "ALL IN on AI" is the strategy Quantium, a data analytics and AI consulting company, launched as a company-wide commitment to put AI at the center of everything it does. Building AI into products and solutions is only part of it. According to Anthropic's case study on Quantium's use of Claude, the strategy also means that every team member uses AI daily in their work, that staff are trained to get the most out of AI, and that the company sets clear goals for AI adoption.